An empty `CMA_MCP__ALLOWED_HOSTNAMES` still counts as set. On a self-hosted Claude Managed Agents server, that environment variable takes precedence over the settings file's `mcp.allowed_hostnames` whenever it's set, whatever its value. When you allow the MCP server, authorization server and token endpoint hosts for workload authorization grants (beta, per-agent OAuth access tokens), update the variable along with the file.